An auditor asks why a particular ledger movement was left out when a consolidation rule in TRES Finance seemed to describe it well.

The tres-rollup-review skill, from the TRES Finance plugin for Claude Code, describes how a rollup rule selects sub-transactions, mirroring the engine's `query_sub_transactions`. A sub-transaction must match all of the following:

- the wallet, `belongsTo_In: [internal_account_id]`
- the asset key, `asset_In: [asset_id]`
- the `platform`
- the direction, with `balanceFactor` matching `balance_factor`

Already-rolled-up sub-transactions (`excludeRollups`) are excluded, and so are derived, locked or synced ones. The rule's `fees` setting also applies. A rule may be narrowed further with `method_ids`, `min_amount`/`max_amount`, `subtx_type`, `sender_identifier`/`recipient_identifier` and `original_sender_prefix`/`original_recipient_prefix`.

Because every condition must hold, the auditor can check the movement against each one. A single mismatch, or a locked or synced state, explains the omission.